**Is there some hidden way to issue an Admin API key for a Claude Enterprise parent organization? I need its usage and cost numbers.**

There isn't one. Claude Enterprise parent organizations carry no Admin API keys, and they do not show up in Claude Console at all. For a parent organization of this kind, the Analytics API key is the only route to usage and cost data.

Use that key with the Usage and Cost Analytics API (beta). Claude Enterprise organizations can also use it with the legacy cost and usage endpoints of the Claude Enterprise Analytics API. Skip the legacy Usage and Cost API, which takes Admin API credentials and isn't available to Claude Enterprise organizations.